**Where `updated_at` is exact and where it can lag**

`updated_at` records, in UTC, the last call of a Compliance API local session, a Claude Enterprise session on a user's machine. List results give only a lower bound: the value can briefly trail true activity for a session still active at a page boundary or at the upper end of a `created_at` window. Retrieving the session or its messages always reflects the exact latest retained call. A periodic reconciliation pass over an older window is consequently more thorough than enlarging the polling overlap.